# How to check a C# project before adopting Anthropic.Mcp 1.0.0

These steps apply to a project that uses the Anthropic C# SDK and is about to take version 1.0.0 of the Anthropic.Mcp package. MCP stands for Model Context Protocol, an open standard. The 1.0.0 release, dated 2026-10-21, marked two of its changes as breaking, meaning that a project may need adjustment to adopt it. Each one gets its own check.

**1. Find the version of `Anthropic` that the project uses.** `Anthropic` is a separate package from Anthropic.Mcp, with its own version number.

**2. Compare that version with 13.0.0.** In the 1.0.0 release, Anthropic.Mcp started requiring `Anthropic` 13.0.0 or later. The requirement is a minimum, which gives these cases:

| `Anthropic` version in the project | Meets the requirement of Anthropic.Mcp 1.0.0? |
|---|---|
| Below 13.0.0 | No |
| Exactly 13.0.0 | Yes |
| Later than 13.0.0 | Yes |

**3. Raise `Anthropic` if it falls short.** A project below the minimum has to move `Anthropic` to 13.0.0 or later in order to use Anthropic.Mcp 1.0.0.

**4. Account for the new API version.** The other breaking change in 1.0.0 was support for API version 2026-10-21. The same item was also the release's one listed feature, so it should be reviewed as a breaking change even though its wording describes an addition.

Steps 1 to 3 cover the dependency minimum and step 4 covers the API version. Together they address both breaking changes that the 2026-10-21 release reported.